**Turn preparation in Resumable Messages: the four-step checklist**

Turn preparation is the cleanup required before a new `user` message continues an unfinished turn that has no usable resumption token in Resumable Messages, a Claude Platform beta.

1. Open the `user` message with a `tool_result` for every `tool_use` block, skipped calls excepted. Following a refusal, send error results and don't run the calls.
2. Delete `server_tool_use` and `mcp_tool_use` blocks that lack a result and aren't skipped.
3. Delete any `connector_text` block not followed by a tool call or `fallback` block.
4. If Claude should see the incomplete text, copy it into a `text` block that closes the `assistant` message.